Can a person on a phone read your permission screen, where they allow Claude to access their account, and press its allow button? It's worth verifying, since a phone's browser or a small window is where that person might be when adding your connector in Claude. Run the same small-size check on the rest of your pages for sign-up with Claude, which is a Beta Service.